**Finance is asking two things about Claude Platform on AWS: what unit we're charged in, and where we cap spending. Is the cap an AWS setting?**

The cap is set on the Anthropic side: you configure spend limits in the Claude Console, even though the charges come through AWS.

As for the unit, Claude Platform on AWS usage is billed through AWS Marketplace in Claude Consumption Units. This takes the place of prepaid credits, so a team moving from an organization that ran on prepaid credits should tell finance that the billing model is different. For their notes: billing channel, AWS Marketplace; billing unit, Claude Consumption Units; spend limits, Claude Console.